Priya exported the shelf counts for her candle studio into a spreadsheet and wants to know when her jars and wicks will run out. Nothing in the file says when anyone did the counting. The inventory-planner skill in Anthropic's Small Business plugin tells Claude to ask her for the as-of date of the stock count, the day on which those counts were true. The skill lists this date as needed for the accuracy of everything and calls a stale count "the most common silent error here." It also notes that the date is almost never in an exported CSV file, which is why Claude has to ask. According to the skill, the as-of date is the difference between a stockout date that is right and one that is two weeks late.